A podcast preparation tool needs Claude to look up a guest online and read the articles it finds. Having written custom tools before, the developer begins drafting a description and an input schema for "search" and "open page", then wonders what the request should really contain.

On the Claude API, web search and web fetch are server-side tools, so each is declared in the `tools` array with a versioned `type` and a `name`:

```json
{
  "tools": [
    { "type": "web_search_20260318", "name": "web_search" },
    { "type": "web_fetch_20260318", "name": "web_fetch" }
  ]
}
```

The `web_search` entry lets Claude search the web, and the `web_fetch` entry lets it retrieve page content. With both declared, Claude handles queries, fetching and result processing, and the podcast tool has no search code of its own to run.